**Q: I'm new to this feed. How would I know whether someone allowed an environment to reach MCP servers or package managers?**

A: Read the `network` entry in the `updates` array of an `environment_updated` activity, which the Claude Compliance API returns from `GET /v1/compliance/activities`. It reports egress, meaning outbound traffic, with four optional booleans. `previous_allow_mcp_servers` and `current_allow_mcp_servers` say whether MCP server egress was allowed before and is allowed after the change. `previous_allow_package_managers` and `current_allow_package_managers` do the same for package managers.

Don't read a missing value as `false`. A `previous_` field is unset when the earlier networking mode has no such setting, and a `current_` field is unset when the new mode has none.